# Questions from a first-time MCP SEP author

**I want to add an RPC method to the Model Context Protocol (MCP). Can I just send a pull request?**
No. A new method, such as a proposed `tools/execute`, needs a Specification Enhancement Proposal (SEP). So does changing or removing a feature or method, adding a capability negotiation field, or altering a transport. The same holds for backward-incompatible changes, changes to message formats or schema structure, interoperability conventions supported outside the core specification, governance or process changes, and anything controversial or open to several plausible designs, such as how authorization works.

**What am I committing to as author?**
You write a design document that specifies the feature or process and gives its rationale. You also build consensus and record the opinions of those who dissent.

**What if my complaint is about the SEP process?**
Changing that process requires a SEP of the Process type.

**Only an interest group works on my topic. Can it sponsor me?**
It can help frame the problem, but a working group does the sponsoring. The interest group can start one through the forming-a-group process. Where no working or interest group covers the area, you propose a new working group yourself, and a `#general` thread on Discord can help find members.

**Where does the file go?**
Copy `seps/TEMPLATE.md` to `seps/0000-<slug>.md`, complete it, and open a pull request against `modelcontextprotocol/modelcontextprotocol` titled `sep: <description>`.

**I'm not in the `modelcontextprotocol` GitHub organization. What changes?**
Ask the working group's leads or the sponsor to open the pull request and name you as its author.